Priya runs IT procurement at a logistics company, and her team waits for software features to leave testing before it plans a rollout. She had heard that Anthropic was trying out a way to combine Claude's chat with Cowork, and she wanted to know whether that work was still in beta.

Anthropic's Claude changelog answers her question. The feature is called Unified Claude, described as one experience for chat and Cowork, and the changelog announced that it became generally available for Claude Enterprise organizations after a public beta. The entry is filed under the Enterprise account type and addressed to IT and admins. Since Priya's company is on Claude Enterprise, the announcement covers her plan, and she can treat Unified Claude as a generally available feature when she schedules the change.